# Troubleshooting workspace administration in the Anthropic TypeScript SDK

These entries cover `client.organization.workspaces` in the Anthropic TypeScript SDK and two of its nested resources, `rateLimits` and `members`. The notation `{ ...params }` means the method's params object.

**There is no `delete` on `client.organization.workspaces`.** Workspaces are archived. Call `archive(workspaceID)`, which posts to /v1/organizations/workspaces/{workspace_id}/archive and returns the `Workspace`.

**A workspace edit was written as its own HTTP call with the wrong verb.** Updates are POST requests. `update(workspaceID, { ...params })` posts to /v1/organizations/workspaces/{workspace_id}, the same path that `retrieve(workspaceID)` reads with GET. Both return a `Workspace`.

**A rate limit update was given the workspace ID.** The signature is `client.organization.workspaces.rateLimits.update(rateLimitID, { ...params })`, so the leading argument identifies the limit. The request is POST /v1/organizations/workspaces/{workspace_id}/rate_limits/{rate_limit_id}, and the result is one `WorkspaceRateLimit`. To see a workspace's limits, call `client.organization.workspaces.rateLimits.list(workspaceID, { ...params })`. That is GET /v1/organizations/workspaces/{workspace_id}/rate_limits, and it returns `WorkspaceRateLimitsPageCursor`.

**A call for one member was given the workspace ID.** Methods that act on a single workspace member start with the user ID, and all target /v1/organizations/workspaces/{workspace_id}/members/{user_id}:

```ts
await client.organization.workspaces.members.retrieve(userID, { ...params }); // GET
await client.organization.workspaces.members.update(userID, { ...params }); // POST
await client.organization.workspaces.members.remove(userID, { ...params }); // DELETE
```

**Code expects a `WorkspaceMember` after removing a member.** Of those three calls, only `retrieve` and `update` return `WorkspaceMember`. The `remove` call returns `MemberRemoveResponse`.